Blue-green and canary are two release strategies in the example Kubernetes Operations skill of the enterprise-devops sample plugin (plugin-dev, anthropics/claude-plugins-official). Blue-green runs two complete environments: deploy the new version as green, test it, switch traffic to green, and keep blue for quick rollback. The skill recommends it for critical services that need instant rollback. Canary rolls out to a subset of users: deploy the canary version to 10% of traffic, monitor metrics and errors, increase traffic gradually, then complete the rollout or roll back. It is recommended for high-risk changes where gradual validation is wanted.